**I've used finance tools for years, and I figure hooking Claude up to PocketSmith just gets me spending totals in a chat window. Isn't that all it is?**

PocketSmith says otherwise. Its Claude marketplace listing for the PocketSmith Complete Access connector, which gives Claude access to your PocketSmith data, says it goes beyond "what did I spend?" According to PocketSmith, the connector lets you uncover unusual merchant and timing patterns and see what your spending reveals about your priorities. The example questions it offers ask for explanations: "why does my cash flow dip next month?" and "what changed our net worth most this year?" These are PocketSmith's own descriptions of what the connector can do.